**`HTTPS_PROXY` and `NO_PROXY` for gateway telemetry**

`HTTPS_PROXY`, when set, makes the Claude apps gateway send its telemetry exports through that proxy. `NO_PROXY` exempts an internal collector so the gateway reaches it directly; this requires Claude Code v2.1.277 or later on the gateway server. An entry can be a hostname or a domain with a leading dot, such as `.internal.example.com`. With no leading dot, the entry matches only that exact name and not the names under it. CIDR ranges don't match. The gateway must be able to reach the collector without the proxy. Any `NO_PROXY` entry also keeps proxy-only egress off.